One agent can serve many sessions in Claude Managed Agents, and it gains a new version whenever an update changes it. A Go service that wants a session on a specific version therefore needs two values from the agent that `client.Beta.Agents.New` returned: `agent.ID` and `agent.Version`. They are sent as `anthropic.BetaManagedAgentsAgentParams{ID: agent.ID, Version: anthropic.Int(agent.Version)}`, with a pointer to it placed in `OfBetaManagedAgentsAgent`. On Go SDK 2.16.0 or older, that field has a trailing s: `OfBetaManagedAgentsAgents`.